Sorting the full thread list of a Claude Managed Agents (beta) session into categories takes two null checks. The list contains the primary thread alongside the child threads, and the primary thread is the one whose `parent_thread_id` is `null` (`None` in Python). A thread that belongs to a workflow run is recognizable because its `workflow_run_id` is set; on all other threads that field is `null`.